# Worked example: interpreting `builtin_m365_call` records

An administrator is reviewing telemetry for the local Microsoft 365 connector in Claude Desktop on 3P, the built-in server that calls Microsoft Graph from each device. The app emits one `builtin_m365_call` event per approved tool call. Five questions come up during the review.

**A record shows `m365_tool` as `outlook_email_search` and `status` as `ok`. What did the user search for?** The record can't say. It names the tool and leaves out both the arguments and the result text. Changing `otlpContentCapture` wouldn't help, because the omission holds for every setting.

**Another record has `status` set to `user_disconnected`. Did the call reach Microsoft?** No tool ran, because the user wasn't signed in to the connector.

**What about `respawn_failed`?** It is the other value for a call in which no tool ran, and it means the app couldn't start the connector or reach it. The remaining possible values are `ok`, `error`, and `cancelled`.

**Twelve records carry `is_write` equal to `true`. Were there twelve writes?** Not necessarily. The attribute is `false` only when the app confirms that the tool does nothing but read, and it is `true` in every other case. The administrator checks each record's `m365_tool` against the connector's read and search tools, sets aside the matches, and counts whatever remains as writes.

**A user remembers declining a call, yet no record matches. Was one lost?** None was created. Declined calls never produce `builtin_m365_call`. The administrator finds the refusal in the session's telemetry, in a `tool_decision` event with `decision` set to `reject`.